A private message to a single participant in a Zoom Video SDK for Linux session needs that participant as the first argument, and a message for the whole session needs only its text. With `chat` as the helper object, the Zoom plugin's Linux guide (anthropics/knowledge-work-plugins) writes the two cases like this:

```cpp
chat->sendChatToUser(user, "Private message");
chat->sendChatToAll("Hello!");
```

Both methods belong to the chat helper, `IZoomVideoSDKChatHelper`, which `getChatHelper()` on the SDK object returns.